"What exactly will be running on my machine?" asks the IT volunteer at a public library, where a developer is testing Claude against a private book-holds server. He wants the list before anything starts.

The developer is using the quickstart for MCP tunnels, a research-preview feature of Claude Platform that links Claude to private MCP servers. Its `docker-compose.yaml` declares three services:

- `mcp-proxy` is the proxy, which terminates inner TLS and routes subdomains to servers. Its image is pinned by sha256 digest.
- `cloudflared` is the other half of the two-container tunnel stack, and its image is likewise pinned by sha256 digest.
- `hello-mcp` is the sample MCP server, built on `python:3.13-slim`.

All three carry the same restart policy:

```yaml
restart: unless-stopped
```

This Compose setup is the shortest path for local testing. Production deployments follow Deploy with Docker Compose or Deploy with Helm instead.